While inspecting raw responses for a food-truck ordering assistant, a developer notices two headers that both look like request identifiers. Her logging code saves only one of them, and she wonders whether something in her network added the other. The assistant calls Claude through Claude Platform on AWS.

Both are expected. Claude Platform on AWS, the Anthropic-operated platform on AWS, returns two request IDs:

- `request-id` is the standard Claude API header, a globally unique request identifier such as `req_018EeWyXxfu5pfWkrYcMdjWG`.
- `x-amzn-requestid` is an additional AWS request ID, sent alongside the standard one.

The AWS header does not replace `request-id`. Extending the logger to read both headers by name leaves her with both identifiers for any order that needs investigating. The Claude Platform on AWS documentation on request IDs describes the dual-ID handling pattern.